A developer building a meeting-notes assistant wants the agent's API key to appear in authorization headers but never inside the JSON payloads the agent posts.

Claude Managed Agents (beta, header `managed-agents-2026-04-01`) handles this through vaults, which are collections of credentials for an end user. An `environment_variable` credential puts an opaque placeholder in the sandbox and swaps in the real secret as a request leaves. Its `auth` accepts an optional `injection_location` object, placed beside `networking` rather than inside it. The object has two boolean fields, `header` for request headers and `body` for the request body, and they decide which parts of an outbound request receive the secret.

The `auth` value in Python:

```python
auth = {
    "type": "environment_variable",
    "secret_name": "NOTION_API_KEY",
    "secret_value": "ntn_your-secret-here",
    "networking": {"type": "limited", "allowed_hosts": ["api.notion.com"]},
    "injection_location": {"header": True},
}
```